A team running a customer support bot on Claude Fable 5.1 has rewritten how its code trims chat history. They already score the bot with an eval, and they want proof that the rewrite helped.

Their problem concerns preserved thinking in the Claude API: each `thinking` block's `signature` records the system prompt, tools and messages before it, so editing earlier turns invalidates later reasoning. A project with an eval validates the migration with the three-arm protocol, an A/B/C experiment. Arm 1 is the harness (the code that builds requests) as it stands today. Arm 2 is that same harness with `drop_block` set, which drops invalidated reasoning instead of failing the request. Arm 3 is the fixed harness, also with `drop_block`. All three arms use one frozen set of inputs, so the team fixes its list of support conversations before comparing anything.